Rafael's recipe-costing MCP server is connected to Claude on claude.ai, and one restaurant owner reports that a tool keeps failing with "Unexpected error while invoking tool". He wants to work out whether his code is at fault and how widespread the failure is.

Since this message means that his server received the call and returned an error result, Rafael compares the failing call inside and outside Claude. First, he runs the same tool call against his server in MCP Inspector (`https://modelcontextprotocol.io/docs/tools/inspector`) and compares the result with the error Claude reports. Second, he checks the server's logs for the tool handler's error at the time of the failure, and whether the failure hits every user of the connector or one account. If neither check reveals the cause, he reports the problem to Anthropic with the tool name and the time of the failure.